**I already set up a bunch of MCP servers in Claude Desktop. Do I really have to add each one again for Claude Code?**

No, provided you're on macOS or Windows Subsystem for Linux (WSL). Claude Code has an import command for Model Context Protocol (MCP) servers that you configured in Claude Desktop:

```bash
claude mcp add-from-claude-desktop
```

The command reads the Claude Desktop configuration file from its standard location on those two platforms. It then opens an interactive dialog where you pick which servers to bring over, so you don't have to take all of them. macOS and WSL are the only platforms where this import works.